The maintainers of an open-source astronomy logbook want to try `claude-opus-5-6`. A contributor's pull request swaps the model name and leaves the dated sandbox setting alone, reasoning that it has always worked.

Past success is no promise here. For the Claude API's code execution tool, which runs Claude's Bash commands and file edits in a sandboxed container, older tool versions aren't guaranteed to stay compatible with newer models. Adopting a model is the moment to check tool versions and API support, and to prefer the newest version the integration supports.

The current versions, oldest first, are `code_execution_20250825`, `code_execution_20260120` and `code_execution_20260521`, and every supported model accepts all three. The reviewer can confirm that the new model takes the tool by reading `capabilities.server_tools.code_execution.supported` from the Models API, then ask for `code_execution_20260521` if the logbook's integration supports it.